A platform team already sends all of its cloud AI traffic through Azure API Management and wants the desktop assistant to follow the same path instead of calling the resource directly. They run Claude Desktop on 3P (Claude Desktop with a third-party inference provider) on Microsoft Foundry.

The key for this is `inferenceFoundryBaseUrl`, labeled **Azure AI Foundry base URL**. Set it to the base URL of a gateway or proxy that you operate, including any path, for example `https://llm-gateway.example.com/foundry`. That URL replaces the default `https://<resource-name>.services.ai.azure.com/anthropic` endpoint in both the Claude and Code tabs. Keep `inferenceFoundryResource` configured, because it is still required and should name the resource behind the gateway. The Claude add-in for Microsoft 365 does not apply this key yet and keeps calling the resource endpoint directly.